`sources` is a read-only block of the `anthropic_beta_claude_tag_slack_channel` data source in the Anthropic Terraform provider (public beta), which describes a Slack channel set up for Claude Tag. The block has one member per setting, and each member names the settings level or levels that the matching value in `settings` comes from. Its six members are `enabled`, `environment_id`, `guest_policy`, `instructions`, `model` and `reply_mode`.

```text
sources.enabled
sources.environment_id
sources.guest_policy
sources.instructions
sources.model
sources.reply_mode
```